# How to transcribe a browser microphone with Zoom Scribe

Zoom Scribe is file-oriented. For that reason, the Scribe skill in the partner-built Zoom plugin for Claude (anthropics/knowledge-work-plugins repository) says to model a browser microphone experience as repeated short uploads, not a long-lived stream. It calls the technique pseudo-streaming.

**Before starting.** The skill says this is not the preferred production design for live audio capture. Use it only when a lightweight browser demo or rough incremental transcript is acceptable, and use `rtms` for true live media streams.

**Steps**

1. Capture the browser microphone audio with `MediaRecorder`.
2. Flush short chunks to your backend.
3. Submit each chunk through the async fast-mode wrapper. Fast mode is Scribe's `POST /transcribe` path, and its requests require `file` and `config`. Options commonly set in `config` are `language`, `word_time_offsets`, `channel_separation`, `timestamps`, `output_format`, `profanity_filter` and `diarization`.
4. Poll by request ID.
5. Append the transcript chunks in order.

**Starting values**

| Setting | Recommendation |
|---|---|
| Chunk size | `5 seconds` |
| Acceptable range | `5-10 seconds` |
| Concurrent in-flight chunks | `2-3` |

**Why the pattern works.** The skill gives two reasons. Longer synchronous requests risk a frontend `504`, and short chunks lower that chance. The user also sees the transcript update incrementally, with no wait for one long request to finish.